Token Weather, a Claude Code mod in the anthropics/claude-code-playground repository that shows a context-window forecast above the prompt, was built with Claude in Claude Code. Its test runs and screenshots used Claude Haiku 4.5. The README explains that choice: Claude Haiku 4.5 has a 200k window, which shows the forecast change within a few turns. The model was needed for the test sessions only, as the mod itself doesn't call a model.